**Q: I'm new to hooks. I set one up on my Claude Code database subagent to stop SQL writes, but how do I know it works?**

Ask the subagent to run an `UPDATE` statement. Your `PreToolUse` hook runs its script before the Bash call executes. When the script matches the write keyword, it exits with code 2, Claude Code blocks the command, and the subagent sees the message that the script wrote to stderr. With these lines in the script's matching branch:

```bash
echo "Blocked: Only SELECT queries are allowed" >&2
exit 2
```

the subagent sees `Blocked: Only SELECT queries are allowed`.

If nothing is blocked, check that the script is executable on macOS or Linux, and that you trusted the folder of a project-level subagent. Passing this test doesn't cover writes without the matched keywords, so connect with a read-only database user.